A bike shop owner, Hannah, is hiring a mechanic. Her ad and interview questions arrived as a styled page, as she had asked, but the letter offering the job came as a file. She wonders why one item differs.

The `job-post-builder` skill in Anthropic's Small Business plugin treats these documents according to where they go. The job post and the interview guide follow the owner's document format preference, because both are typically pasted or read, not filed.

The offer letter stays a real file by default because Phase 6 of the skill routes it to DocuSign, which needs an actual document to attach. The plugin's `shared/document-format.md` describes this as its override rule at work and not an exception to it. Under that rule, a preference for HTML removes only courtesy files, never a file that the mechanism requires.